**Q: An unfamiliar `agent.thread_context_compacted` event turned up in my Claude Managed Agents log. Did something fail?**

A: That event reports compaction, which means the conversation history was summarized so that it would fit in context. Managed Agents emits `agent.thread_context_compacted` when this summarization happens, so its presence tells you that the history grew large enough to need squeezing.

The event includes `pre_compaction_tokens`, which lets you see how much was squeezed. Like other events, it has an `id` and a `processed_at` timestamp. Logging those alongside `pre_compaction_tokens` shows where in a long session the history was summarized and how large it was beforehand.